**Incident review: a placeholder reached the third-party API**

*Background.* An agent on Claude Managed Agents (beta, header `managed-agents-2026-04-01`) called an external service using an environment variable credential from a vault. With this credential type the sandbox sees an opaque placeholder, and the real secret is substituted at egress. The credential's `injection_location` object has two booleans, `header` and `body`, which say where in the request substitution happens.

*What went wrong.* The credential had been created in the Claude Console, which enables header injection only unless body injection is turned on in the form. The client sent its key in a form-encoded body, so the literal placeholder went out and the service rejected it.

*Options considered.* One engineer proposed archiving the credential, creating a new one and restarting the session. None of that was needed. On an environment variable credential, `injection_location` is editable, as are the secret value and `display_name`. Replacement is required for the structural fields that lock at creation: `mcp_server_url`, `secret_name`, `token_endpoint` and `client_id`.

*Fix.* The team updated the credential with:

```json
{"injection_location": {"body": true}}
```

Updates merge one field at a time, so `body` became enabled and `header` kept its existing value of `true`.

*Effect on the live session.* A location change travels the same route as a secret rotation. The platform re-resolves credentials periodically while a session runs, which is also how archival and deletion reach it. The session picked up the change without a restart, and the new locations applied to its subsequent outbound requests.

*Follow-up.* The body is the broader exposure surface, because payloads are often built from content the agent is handling. The team kept its other credentials header-only.